# Worked example: a recurring "Couldn't check this channel" reply in Claude Tag

A member mentions Claude in `#company-wide`, a very large Slack channel, and Claude Tag responds:

> Couldn't check this channel just now. Please try again in a moment.

**First step: retry.** The admin who gets the report knows that Claude looks for guests before replying, and that this text means the check couldn't complete. Either the guest-policy lookup or Slack's membership check failed briefly, and Claude chose to skip the reply over the risk of posting in front of a guest. Since this isn't a configuration error, she asks the member to mention Claude again, which usually clears it. It does.

**Second step: notice the pattern.** Over the following days the same channel produces the message repeatedly. Repeats in one channel suggest that the membership check may be failing because the channel is unusually large.

**Third step: weigh the setting.** Switching **How should Claude work in channels with guests** to **Full access** usually ends the message, because Claude then skips the guest check in every channel that the scope covers. A scope here is the channel, its workspace, or the **Slack** page. Only an organization Owner can choose **Full access**, so the admin brings in an Owner, and they first consider what that value exposes.

**Fourth step: apply it narrowly.** The Owner opens `claude.ai/admin-settings/claude-tag`, goes to the **Channels** tab under **Claude's access**, selects `#company-wide`, and sets the value on its **Advanced** tab. Selecting the workspace or **Slack** there would have applied the value to every guest channel in that wider scope, so the channel's own page keeps the change to one channel.